A deployment defined with the Anthropic Terraform provider can mount at most 500 resources, such as repositories or files, into each session's container. It can reference at most 50 vaults holding credentials for the agent to use in sessions. It can carry 16 key-value pairs at most, with a 64-character limit on keys and a 512-character limit on values. On `anthropic_beta_deployment`, these limits belong to `resources`, `vault_ids` and `metadata`, all optional. A further optional string, `description`, explains the deployment's purpose.